Testing AI against previously completed work, as taught in Claude Academy's Claude 101 course, is not limited to one kind of analysis. It suits any analytical task you are thinking of delegating, including donor analysis, budget forecasting, survey synthesis and outcome tracking. The order stays the same in each case: test first, validate what works, and then either apply the approach with more confidence or learn that the task is one you shouldn't delegate at all.